**A `.ssh` that points into `dotfiles`, under srt on Windows**

Moving `.ssh` or `.config` into a `dotfiles` directory and linking back does not drop the exclusion in Anthropic Sandbox Runtime (srt) on Windows (alpha). Provided the target lies inside the profile, it takes over the exclusion, either whole or for just the right children, and its real location is recorded with the grant. Resolution proceeds link by link and stops at the edge of this machine's drives, so a path to a network share is reported instead of followed. The profile read grant itself neither grants through nor writes on junctions and symbolic links.